**I stopped our Claude Enterprise MCP tunnel's Docker Compose stack, but `docker compose ls -a` still lists another project from the same folder. Did I miss something?**

Yes, each project from that directory needs its own stop command. The basic command, run in the install's deployment directory, stops the tunnel client and removes the containers:

```bash
docker compose stop tunnel-client && docker compose down
```

For every other project that `docker compose ls -a` shows from the directory, repeat it with `-p <name>` after both uses of `docker compose`:

```bash
docker compose -p <name> stop tunnel-client && docker compose -p <name> down
```

One item lives outside Compose: if the host's schedule has a daily renewal for this install, remove it. Do all of this for every install of the tunnel stack.